An early-stage founder selling software to large Japanese companies wanted to know which named firms would speak at Anthropic's Tokyo day for founders, and on what topics.

The Founder stage schedule for Code with Claude: Extended Tokyo, on 11 June 2026, included four such sessions. "Building AI-native across industries with NTT, Mizuho and Mercari" was listed for 10:00–10:30, with Takashi Ebihara, Tatsuto Fujii and Carlos Donderis. Hitoshi Tsuyuki and Sumiki Hori of Tsukumo Labs Inc. were down for "The last mile is the spec" at 13:15–13:45, presented in Japanese. Kenta Yamamoto of primeNumber Inc. had "Code less, query more with sub-agents and data" at 14:00–14:30, also in Japanese. "Rewriting Bun in Rust," by Jarred Sumner of Anthropic, was set for 15:30–16:00.